On Monday, an engineer for a wedding-planning assistant notes several old object versions under `media/` in the Claude safety-data bucket. By the following week they're gone, and she suspects a teammate's cleanup script.

The bucket's own lifecycle rules explain it. The setup file for customer-owned storage, a feature of Enterprise Frontier Safeguards (EFS, in beta) on Claude Platform, creates the Amazon S3 bucket with versioning on and with these housekeeping rules:

| Target | Action |
| --- | --- |
| Old versions under `slab/` and `media/` | Deleted after 3 days |
| Incomplete multipart uploads | Stopped after 7 days |
| Inventory reports | Expired after 14 days |
| Leftover delete markers | Removed |

The versions she noted fell under the 3-day rule. Separate rules, with longer periods, govern Transcripts and Safety Case files.